Educators in pK–12 settings work with limited resources, answer to multiple stakeholders and do mission-driven work, and those conditions raise their own considerations when collaborating with AI. To address them, Anthropic's course "AI Fluency: Framework & Foundations" was adapted for this audience. The resulting educator-focused version is the Claude Academy course "AI Fluency for pK–12 educators."